**jq is choking on a Managed Agents response with "control characters … not allowed". My guess is that the system prompt is in the payload with raw newlines. Am I close?**

That's the cause. The launch-your-agent skill's troubleshooting list explains that the Claude Managed Agents response embeds the agent's `system` prompt with literal newlines, which jq rejects. Its fix is to parse with `python3` and `json.JSONDecoder(strict=False)` instead of jq. The skill's API reference shows this one-liner, which reads a response saved to `/tmp/resp.json` and prints its id:

```bash
python3 -c "import json,sys; d=json.JSONDecoder(strict=False).decode(open('/tmp/resp.json').read()); print(d['id'])"
```

Curl writes the response to that file when you pass `-o /tmp/resp.json`.